A game studio wants an agent to triage crash logs, hosted on the Google Kubernetes Engine (GKE) cluster that already runs its build jobs. Before booking an afternoon for the install, the infrastructure lead wants to know whether that cluster qualifies.

Self-hosted Claude Managed Agents requires Kubernetes 1.30 or later, plus three capabilities:

* **The Agent Sandbox controller.** On GKE, this comes from the Agent Sandbox add-on.
* **Nodes that run gVisor.** On GKE, a GKE Sandbox node pool provides them.
* **A network plugin that enforces NetworkPolicy.** On GKE, either Dataplane V2 or Calico does this.

The lead checks the cluster version, then each item, and adds whatever is missing before running Helm. If the studio later moves to a cluster that isn't GKE, the install steps stay the same, but the cluster prerequisites and a few chart values differ.